**Giving Claude Code reference knowledge or a repeatable workflow**

A team might want Claude Code to consult its API style guide, or to run a deployment checklist whenever someone types a command such as:

```
/deploy
```

Both needs are met by the same feature, the skill. Workflow skills are triggered with `/<name>`, while others serve as reference material. Users can write their own, and some come bundled with Claude Code, including `/debug`, `/batch`, and `/code-review`.